The /signature-request skill in Anthropic's Legal Productivity Plugin has a fallback for when no e-signature tool is connected. In that case it tells Claude to generate a signing instruction document, provide the document formatted for wet signature or manual e-sign, and list all signers along with their contact information. This fallback is part of Step 4, Route for Signature.